Pavel works on a Mac and tried to call his new plugin test `con`, short for "conversion". The command refused it, which surprised him because he wasn't on Windows.

`claude plugin eval init` (Claude Code v2.1.269 or later) takes a case name for the test case it creates, and the name has rules. It must start with a letter or digit and contain only letters, digits, `.`, `_`, and `-`. On every platform, the command also refuses names that Windows can't store, such as `con` or a name ending in `.`.

A longer name meets the rules, here with `--bare` to write a blank template:

```bash
claude plugin eval init unit-conversion_1 --bare
```